**Q: If I describe a new AI project to the policy-monitor skill, what does it actually compare my project against?**

The policy-monitor skill belongs to the AI Governance plugin (ai-governance-legal) in Anthropic's anthropics/claude-for-legal repository. When you give it a description of a proposed practice, it runs in direct query mode and checks that practice against your current AI policy and your use case registry.

The comparison covers six points: use case category, scope of AI use, automated decisions, disclosure to affected parties, vendor data use, and human oversight. It is laid out as a table that sets the policy or registry position beside the proposed practice, with a verdict column whose values are 🟢 Covered, 🟡 Gap or 🔴 Conflict.

```
/ai-governance-legal:policy-monitor "We want to use AI to automatically flag expense reports for review"
```